**Q: A friend told me that with the IBKR integration, you tell Claude to buy a stock and it places the order on the market right away. That sounds risky. Is it true?**

No. The Interactive Brokers (IBKR) listing in the Claude marketplace states: "Claude never submits orders directly to the market." What you can do is prompt Claude to draft trade instructions. The listing's example, whose symbol is illustrative and not a recommendation, is "Buy 100 shares of AAPL at a limit of $200". The drafted instructions are sent to your IBKR account, where they come to you for review and approval. Claude's part is preparing the instruction, and approving it is your part.